4000 genes is the number kept from the RNA side of a CITE-seq dataset before totalVI training in `citeseq_totalvi.md`, a reference in the scvi-tools skill of Anthropic's Bio-Research plugin. A comment there says "Use more for CITE-seq". Proteins are unaffected, since totalVI takes all of them. The selection of these highly variable genes (HVGs) runs on the `"counts"` layer with the `"seurat_v3"` flavor, by batch where a `batch` column exists, through scanpy's `sc.pp.highly_variable_genes`.

```python
sc.pp.highly_variable_genes(
    adata,
    n_top_genes=4000,
    flavor="seurat_v3",
    batch_key="batch" if "batch" in adata.obs else None,
    layer="counts"
)
adata = adata[:, adata.var["highly_variable"]].copy()
```